**Q: What does a successful response look like when I set a workspace rate limit?**

Here is an example 200 response from the Claude API's Set Workspace Rate Limits endpoint (`POST /v1/organizations/workspaces/{workspace_id}/rate_limits/{rate_limit_id}`), with placeholder values:

```json
{
  "group": {
    "id": "id",
    "display_name": "display_name",
    "type": "model_group"
  },
  "limits": [
    {
      "org_limit": 0,
      "source": {
        "type": "workspace"
      },
      "type": "type",
      "value": 0
    }
  ],
  "models": [
    "string"
  ],
  "rate_limit_id": "rate_limit_id",
  "type": "workspace_rate_limit",
  "workspace_id": "workspace_id"
}
```

The `group` object carries `id`, `display_name` and a `type` such as `"model_group"`. Each item in `limits` has `org_limit`, `source`, `type` and `value`. The remaining top-level fields are `models`, `rate_limit_id`, `workspace_id` and `type`, which is `"workspace_rate_limit"`. This `WorkspaceRateLimit` object is the targeted rate-limit group's entry with your request applied.